`anthropic-ratelimit-*-limit` names a set of Claude API response headers that report your rate limits. Its companion set, `anthropic-ratelimit-*-remaining`, reports the quota you have left. The asterisk in each name is a wildcard, so each pattern covers more than one header. Both sets are worth checking when a request fails with HTTP 429 (`rate_limit_error`), together with `retry-after`, which gives the seconds to wait before retrying.